# Troubleshooting unexpected Voyage AI embedding values

These entries cover Voyage AI embeddings, the text vectors that a Claude application can use for search.

**The vector contains integers where floats were expected.** Check `output_dtype`, which sets the numeric format on supported models. The values `int8` and `uint8` return one-byte integers: -128 through 127 for `int8`, and 0 through 255 for `uint8`. Negative entries are normal for the first and impossible for the second.

**Bits decoded from `binary` output do not match `ubinary`.** Both formats assign 1 to positive values and 0 to values at or below zero, then pack eight bits per integer with the most significant bit on the left. They differ in how the byte is written. The sequence 01001101 is 77 in `ubinary`, but `binary` uses the offset binary method and reports 77 - 128 = -51. Adding 128 to -51 recovers 77.

**Stored vectors are no longer unit length after shortening.** Matryoshka embeddings, such as those from `voyage-code-4`, hold coarse-to-fine representations and can be truncated. Keep the leading dimensions and then normalize again. In Python with NumPy, where `embd` is the list of stored vectors:

```python
import numpy as np

v = np.array(embd)[:, :256]
norms = np.linalg.norm(v, axis=1, keepdims=True)
if np.any(norms == 0):
    raise ValueError("Cannot normalize rows with a norm of zero.")
v = v / norms
```

The check stops a zero-norm row from causing division by zero.

**It is unclear what `input_type` does to the text.** The parameter prepends a prompt before embedding. With `input_type="query"`, "Where is the config file?" is embedded after the prefix `"Represent the query for retrieving supporting documents: "`. With `input_type="document"`, the prefix is `"Represent the document for retrieval: "`. Identical text therefore becomes a different input under each setting.